`downloads.claude.ai` and `storage.googleapis.com` are two configuration-dependent hosts, both on port 443, for Claude Code self-hosted environments (in public beta on Team and Enterprise plans). `downloads.claude.ai` is needed at install time, when you install or update Claude Code on the host with the native installer. During a session it is needed only when sessions install plugins from the official Anthropic marketplace. `storage.googleapis.com` is used at session runtime and supplies the plugin install counts and metadata shown in `/plugin`.